**Troubleshooting: `unauthorized_client` at the code exchange in Linked billing**

*Applies to:* OAuth apps that use Linked billing (beta, Claude API), where customers pay for your product's Claude usage through their own Claude organization.

**Symptom.** A customer approves your app. In the final step of linking, your back end exchanges the one-time code for a connection to the customer's organization, and the exchange fails with `unauthorized_client`.

**What to check.** See whether the app has a default workspace. This is the one workspace of your organization in which requests that carry a customer's own access token run, stored as the `connection_token_workspace_id` setting. A team that never plans to use customers' tokens may skip it, but every new app requires one, and the exchange is refused without it.

**Fix.**

1. Open the app in the Claude Console and go to **Client authentication**.
2. Look for **Default workspace for platform auth mode OAuth tokens**. If it is missing, first save an operator service account, the non-human account that bills your linked customers. The setting shows up only after that.
3. Click **Choose workspace**, then select an unarchived workspace that has the service account as a member, and click **Save**. The built-in **Default** workspace is always an option, because every service account belongs to it.

**Retrying.** This refusal leaves the code unspent. After setting the workspace, you can submit the same code again, provided that it is still within its 5 minutes. Keep in mind that a saved change can take a few minutes to reach `auth.claude.com`, Anthropic's authorization server.

**Prevention.** Set the default workspace during setup, and allow a few minutes after your last change before linking a customer.